**Q: In Claude Managed Agents I reviewed a pending call that runs a file in the working directory, and I read the file too. If I confirm ten minutes later, am I approving what I read?**

You are approving the call's input and nothing more. With async tools in Claude Managed Agents (beta, header `managed-agents-2026-04-01`), the agent calls tools from scripts, and other calls can run while yours waits. Those calls can change files, the shell's working directory, and the shell's environment variables. A confirmation doesn't cover the files or the shell state that the call reads. The input you saw can be identical at run time while the file it names has different contents, or while the shell is in a different directory.